A home renovation estimator on Claude Fable 5.1 reasons at length about each room. Once a room is priced, the developer has no use for that reasoning and would rather give the space to the homeowner's next questions.

Claude Fable 5.1 is one of the models on which the Claude API keeps thinking blocks from previous assistant turns by default, and those blocks count toward the context window like other input tokens. The feature that changes this is thinking block clearing, which overrides a model's default in either direction. On a model that keeps earlier thinking, such as Claude Fable 5.1, it can have those blocks cleared. On a model where the API strips earlier thinking automatically, such as Claude Haiku 4.5, it can have them kept. The estimator needs the first direction.